Thinking tokens are included in the output counts of Anthropic's legal summarization cost table. Per summary, the table lists 6,200 output tokens for Claude Opus 5.5 and 3,100 for Claude Haiku 5.5. Its token counts are based on running the example summarization prompt against the sample sublease agreement. On both models that request used about 105,000 input tokens, a rate of about 1 token per 2.8 characters.